Two screens in a bike-shop parts assistant show supplier catalogs stored with Claude: a table of all catalogs and a detail view of one. The developer has started writing a separate label formatter for each, assuming that the two API calls name their fields differently.

One formatter is enough. In the Claude API TypeScript SDK, the Files API puts `filename` and `size_bytes` both on the items that `client.files.list()` yields and on the object that `client.files.retrieveMetadata()` returns. The `size_bytes` value is the file's size counted in bytes, so any conversion to larger units happens in the app.

```typescript
const label = (f: { filename: string; size_bytes: number }) =>
  `${f.filename} (${f.size_bytes} bytes)`;

for await (const f of client.files.list()) console.log(label(f));

const meta = await client.files.retrieveMetadata("file_011CNha8iCJcU1wXNR6q4V8w");
console.log(label(meta));
```

These calls assume SDK 0.119.0 or later with no beta header, on a platform other than Amazon Bedrock or Google Vertex AI.